**I need an invitation for an event next month and I'm no designer. Am I right that Adobe for Claude can start me off with a template that I then change myself?**

Yes. Adobe for Claude, Adobe's plugin in the Claude marketplace, lists creating and customizing designs among its key capabilities. It finds templates for marketing materials, proposals, invitations, and more. Once you have an invitation template, you can personalize the text, replace and resize the images, and change the colors. You can also refine the design in a live editor. The same steps apply if your project is a proposal or a piece of marketing material.